**Glossary for reading a beta Claude reply in the Anthropic C# SDK**

**`BetaMessage`.** The object returned by `client.Beta.Messages.Create`. Its `Content` property is an `IReadOnlyList<BetaContentBlock>`.

**`BetaContentBlock`.** A discriminated union, meaning a wrapper that holds exactly one of several variants. This union has 18.

**Narrowing.** Finding out which variant a block holds. Code loops over the list and calls a `TryPick*` method inside an `if`:

```csharp
foreach (BetaContentBlock block in resp.Content)
{
    if (block.TryPickCompaction(out BetaCompactionBlock? compaction))
    {
        Console.WriteLine($"compacted: {compaction.Content is not null}");
    }
}
```

**Non-MCP tool results.** Seven variants: `AdvisorToolResult`, `BashCodeExecutionToolResult`, `CodeExecutionToolResult`, `TextEditorCodeExecutionToolResult`, `ToolSearchToolResult`, `WebFetchToolResult` and `WebSearchToolResult`.

**MCP variants.** Three variants: `McpToolListing`, `McpToolResult` and `McpToolUse`.

**Remaining variants.** The eight that bring the total to 18: `Compaction`, `ContainerUpload`, `Fallback`, `RedactedThinking`, `ServerToolUse`, `Text`, `Thinking` and `ToolUse`.

**`BetaCompactionBlock`.** The form in which compaction, a beta context-management feature, shows up in a reply. It is an element of `resp.Content`. Its own `Content` can hold secrets, so it must not be displayed or written to a log.

**`resp.ContextManagement`.** A nullable field that is separate from the block list and holds context-edit metadata. It needs a null check before use.

**`AppliedEdits`.** The collection on `resp.ContextManagement`. Each entry exposes `ClearedInputTokens`:

```csharp
if (resp.ContextManagement is { } ctx)
{
    foreach (var edit in ctx.AppliedEdits)
        Console.WriteLine($"cleared {edit.ClearedInputTokens} tokens");
}
```

The two code samples cover the two places in which a beta reply reports context management: the block list for compaction, and the nullable field for edit metadata.